Assure is DXC Technology's orchestration platform, the piece that ties together its portfolio of insurance solutions. Claude runs inside every layer of it, from reading claims documents to logging each action an agent takes for regulators. When Anthropic's case study on DXC was written, the company had been building on the Claude Platform for about a year to create Assure. The platform is API-driven and tied to DXC's existing solutions, so clients connect without custom setups.